**Name collisions between connectors and your MCP servers**

A claude.ai connector delivered to a self-hosted Claude Code session displaces any MCP server with the same name that comes from the runner host's `.claude.json` or from a repository's `.mcp.json`. In that session, the same-named server isn't connected. Giving your server a different name lets both be used. The rule applies in self-hosted environments, which run cloud sessions on your own infrastructure and are in public beta on Team and Enterprise plans.